**New to this: my Python code has `tool_choice={"type": "tool", "name": "get_weather"}`. What should it look like on Claude Sonnet 5.6?**

That forced choice returns a 400 error on Claude Sonnet 5.6. In the Python SDK, switch to `auto`, turn on strict tool use, and name the tool in the user message. Here `tools` is your existing list of tool definitions:

```python
client.messages.create(
    model="claude-sonnet-5-6",
    max_tokens=1024,
    tools=[{**tool, "strict": True} for tool in tools],
    tool_choice={"type": "auto"},
    messages=[
        {
            "role": "user",
            "content": "What's the weather in Paris? Use the get_weather tool.",
        }
    ],
)
```

For a real request, also set an effort level through `output_config.effort` and give `max_tokens` enough room for thinking. Thinking counts toward that limit on Claude Sonnet 5.6, and without the headroom the response can end before the tool call appears.